Staff at a music festival use two assistants built on the Messages API. The gate assistant has five tools for scanning and reissuing wristbands. The operations assistant combines MCP servers for staging, vendors, transport and staffing, which together supply more than 200 tools. The developer wonders whether both should be built alike.

Tool count points to different answers. The tool search tool, which lets Claude search a catalog and load only the tools it needs, is the fit at 10 or more tools, and also when several MCP servers are aggregated (200+ tools). The operations assistant meets both conditions. For tools that come through the MCP connector, `defer_loading` is set on the `mcp_toolset` entry, either in `default_config` for a whole server or per tool in `configs`.

With fewer than 10 tools, standard tool calling is the better fit, so the gate assistant keeps its five definitions loaded normally.